The author of a family-tree research agent on Claude Mythos 5.2 tidies the history between steps by removing the nudge "Cite the parish record" once Claude has seen it. It looks harmless, since only one short line disappears.

On the Claude API that removal is a history edit. The prompt cache, which matches exact bytes from the start of the prompt, misses from the edited point. On Claude Fable 5.1 and 5.2, Claude Mythos 5.1 and 5.2, Claude Opus 5.5 and 5.6, Claude Sonnet 5.5 and 5.6, and Claude Haiku 5.5, a second loss follows: every thinking block after the removed reminder is invalidated. The nudge should never be deleted. Sent as a `role: "system"` message with `clear_at: "next_user_message"` (beta `mid-conversation-system-clear-at-2026-08-21`, where the platform supports mid-conversation system messages), it renders for one turn and then remains in place, cleared.